**Is there a programmatic way to control which GitHub repos Claude sees from Slack? Clicking through settings for every team doesn't scale.**

Yes, through the Claude Tag API. A Claude Tag Bundle can give Claude access to GitHub repositories wherever you attach that Bundle in Slack. The API lets your own systems read a Bundle's repositories and replace them, so Claude can work with each team's code from Slack.

Check eligibility before building anything. The Claude Tag API is in beta, its beta header is `experimental-claude-tag-2026-10-21`, and it's available to Claude Enterprise organizations only.